**Is Anthropic.Aws just another name for Anthropic.Bedrock?**

*I know Anthropic.Bedrock from the C# SDK, and now I've noticed Anthropic.Aws in the same repo. I assume they're the same thing under two names?*

They are two separate packages. In the Anthropic C# SDK, `Anthropic.Aws` is the AWS provider package and `Anthropic.Bedrock` is the Bedrock provider package. The anthropics/anthropic-sdk-csharp workspace contains both, each under its own name, alongside the core `Anthropic` SDK.

The separation extends to release notes. Every package in the workspace maintains its own changelog, so the version history of the AWS provider is in the `Anthropic.Aws` changelog, and the history of the Bedrock provider is in the `Anthropic.Bedrock` changelog.